**Q: Beginner question: can the instructions I give Claude Code Action mention things like the current repo or PR number without me hardcoding them?**

They can. The `prompt` input of Claude Code Action accepts any GitHub context variable in standard GitHub Actions syntax. The repository name is `${{ github.repository }}`, the PR number is `${{ github.event.pull_request.number }}`, and the issue number is `${{ github.event.issue.number }}`. For text, `${{ github.event.pull_request.title }}` gives the PR title, `${{ github.event.pull_request.body }}` the PR description, and `${{ github.event.comment.body }}` the comment text. The user who triggered the workflow is `${{ github.actor }}`, while `${{ github.base_ref }}` and `${{ github.head_ref }}` are a PR's base and head branches.

Titles, descriptions, comments and branch names can come from people without write access, so the documentation advises passing only numbers, especially in a public repository.